Priya maintains an online booking tool and has been pasting code files into Claude one at a time whenever she has a question. Each answer covers only the piece she pasted, and she keeps going back to copy the file that the first one depends on.

Claude's GitHub integration replaces that routine. It connects GitHub repositories directly to Claude, which gives Claude comprehensive context on the codebase for software development tasks and helps it understand and assist with her code. Priya adds a repository by selecting it from a list instead of copying text. The integration works in two places. In a chat, she uses the "+" button and "Add from GitHub". In a project, she uses the "+" button in the project knowledge section and selects "GitHub". Both routes open a file browser where she chooses specific files and folders.